If Claude cannot search a mailbox, read an attachment, or edit an open draft in Outlook, the version number to check is 137. In Outlook on Windows, that means the version of the Microsoft Edge WebView2 Runtime, the component through which Outlook displays add-ins. In Outlook on the web, it means the version of Chrome or Microsoft Edge. At 137 or earlier, the Claude for Outlook add-in may be unable to perform these actions.